**Will an inventory built from the Claude Tag API include every Bundle in our organization?**

Some will be missing. The Claude Tag API (in beta, for Claude Enterprise organizations only) leaves Bundles that Claude Tag manages for itself out of its lists, and a request for one of them returns `404`. A `404` therefore doesn't prove that the Bundle doesn't exist.

A channel's own Bundle is one example. Claude Tag creates it for a channel, and people change it in claude.ai. Don't confuse these with the on-call Bundle, which claude.ai attaches during an on-call setup: the API does list and read that one, and it refuses only changes, with `400` and `bundle_on_call` for its contents.